The MCP Inspector displays exactly which messages a prompt from an MCP (Model Context Protocol) server will send to Claude. A prompt is a set of pre-built messages, and its text can contain parameters. The Inspector's view includes how those parameters get interpolated into the prompt text, so a value supplied for a parameter such as `doc_id` appears in the place where it lands in the message.